# Review: a draft prompt for exporting memory to Claude

A user moving from another AI service to Claude wrote this prompt to collect their memory for Claude's import flow:

```
Give me a short summary of what you know about me, grouped by topic.
```

Compared with the prompt that Anthropic recommends, the draft has four gaps.

**It asks for a grouped summary.** The recommended prompt says "Do not summarize, group, or omit any entries" and asks the service to preserve the user's words verbatim where possible.

**It names no categories.** The recommended version lists them: instructions about how to respond (tone, format, style, "always do X," "never do Y"); personal details (name, location, job, family, interests); projects, goals and recurring topics; tools, languages and frameworks; preferences and corrections to the service's behavior; and any other stored context.

**It sets no format.** Anthropic's prompt, written to get all of a user's context in one chat, requests every stored memory plus context learned from past conversations. It wants the output in a single code block for easy copying, with entries shaped like this:

```
[date saved, if available] - memory content
```

**It has no completeness check.** The recommended prompt ends by asking the service to confirm, after the code block, whether the set is complete or any entries remain.

A complete export doesn't guarantee a complete import. Memory imports are experimental and in active development, so Claude may not always incorporate imported memories successfully.